`AllowAnthropicCMEKCrypto`, the statement that lets Anthropic's role call `kms:Encrypt` and `kms:Decrypt` in the AWS KMS key policy for Claude customer-managed encryption keys (CMEK), carries a `StringEquals` condition. `<ORGANIZATION_UUID>` is replaced with the Anthropic organization ID, written as the UUID without the `org_` prefix. Removing the condition makes verification of the key fail.

```json
"Condition": {
  "StringEquals": {
    "kms:EncryptionContext:anthropic:org_uuid": ["<ORGANIZATION_UUID>"]
  }
}
```